**Q: Beyond standups and polls, can Geekbot in Claude deal with people being away? And is there anything for looking up who's on the team?**

It has tools for both. Out-of-office entries get four tools in the Geekbot integration for Claude: `create_out_of_office`, `list_out_of_office`, `edit_out_of_office` and `delete_out_of_office`. For people, the integration offers `list_team_members` and `get_current_user`. These six sit among the 17 tools named in Geekbot's Claude marketplace listing, where the rest cover standups, reports and polls. Geekbot is an assistant for Slack and Microsoft Teams, and a Geekbot paid plan is required to use it with Claude.